In-app Workforce Identity sign-in for Claude Code needs several valid fields on the Enterprise Admin Console **Connection** page. **Workforce Identity IdP (OIDC)** takes a **Client ID** and `https://` addresses: an **Issuer URL**, or the pair **Authorization URL** and **Token URL**. **Workforce Identity audience** follows the form `//iam.googleapis.com/locations/global/workforcePools/POOL/providers/PROVIDER`. If **Workforce Identity billing project** has a value, it has to be a Google Cloud project ID or project number. These are the fields to review when the message `one of these is missing, too long, or can't be used` lists `audience, userProject, authFlow, oidc`.